**`ai-search-localized-observation`**

Within the Automations.app plugin AI Search & SERP, which is listed on the Claude marketplace, `ai-search-localized-observation` is a planning skill. It plans controlled, repeated observations of either search results or AI answers. The plans span four kinds of settings: geography, language, device and personalization. The skill respects access limitations when it lays out these observations. It is one of the plugin's 12 independent skills.